A commercial printing company's admins want a small terminal tool with two commands: one that prints every plugin collection in their Claude Enterprise organization, and one that shows a single collection given its ID.

Each command corresponds to a read endpoint of the Plugins API, where these collections are called marketplaces. `GET /v1/organizations/plugin_marketplaces` lists them, and `GET /v1/organizations/plugin_marketplaces/{marketplace_id}` returns one. Both require an Enterprise Admin API key with the `read:plugins` scope.

```python
client = anthropic.Anthropic()

def list_all():
    for m in client.organization.plugin_marketplaces.list():
        print(f"{m.id}: {m.name}")

def show(marketplace_id):
    m = client.organization.plugin_marketplaces.retrieve(marketplace_id)
    print(m.id, m.name)
```

The `for` loop needs no paging logic, since the Python SDK requests further pages on its own while the loop iterates. Claude Console organizations cannot use this API.